Claude Code analytics dashboards are reporting pages that Claude Code provides to organizations. They help an organization understand its developers' usage patterns, track adoption and contribution metrics, and measure how Claude Code affects engineering velocity. Which dashboard an organization opens depends on its plan: one serves Claude for Teams and Claude for Enterprise, and another serves API customers who use the Claude Console.